**Simulating `/clear` in a Claude Code mod test**

*Do I have to reset `$.state` by hand to test how my mod behaves once a user runs `/clear`?*

No reset is needed. Every test begins with each `$.state` value at its default, and that is the same condition `/clear` leaves behind. What remains is to reproduce the event that follows: leave out `session.start`, fire `classic.SessionStart` with `source: 'clear'`, and then check what your mod draws.

```typescript
// Stub that answers after your hook passes the event on with next(e)
on('classic.SessionStart', () => ({}))

await $.classic.SessionStart({ source: 'clear' })

// PANE holds what Claude Code passes to ui.render for this pane
const ui = await $.ui.mount({ ...PANE, surface: 'terminal' })
```

From there, use the handle's `press` and `find` methods to confirm the drawing shows what you expect.